**The illustrations in my Claude-built anatomy explorer come from the anatomogram package, so everything in it is accurate and safe to study from, right?**

Only the pictures come from that package. `@ebi-gene-expression-group/anatomogram` supplies the accurate illustrations, but Claude writes the text in the information panels, including each structure's function, clinical relevance and quick facts. Spot-check that text before you rely on the explorer as a study tool. Click through a few structures and compare what the panels say with your textbook or lecture notes. Where something doesn't match, point it out in the chat and ask Claude to correct it.